Dismissing a finding in Code Review, the managed service in which Claude reviews GitHub pull requests, means resolving the finding's thread yourself on GitHub. One exception matters: when the pull request has a **Claude Approvals** check, that check may not count your resolve. Claude Approvals is the policy feature that can use a review's result to decide who has to approve.